A prompt audit checks prompts against the Claude model that currently runs them. It counts as a free win, meaning that it cuts spend without giving up quality. Run it on the model in use now, then repeat it at each model change. The reason is that every model generation responds to prompts differently, so text aimed at a model no longer in use builds up in the prompt.